When Claude Tag doesn't answer in a Slack Connect channel or in a channel shared across an Enterprise Grid, the absence of Slack guests doesn't rule out guest restrictions as the reason. In these shared channels the restrictions can be in force with nobody holding guest status. The setting to check is the guest policy, labeled **How should Claude work in channels with guests** in claude.ai and named `guest_policy` in the Claude Tag API, a beta that only Claude Enterprise organizations can use.